**`resumeFromRunId` field of the `Workflow` tool (TypeScript Agent SDK v0.3.149 and later)**

`resumeFromRunId` is an optional string that takes the run ID of a prior `Workflow` invocation to resume. It works in the same session only. On resume, completed `agent()` calls in the workflow script whose inputs are unchanged usually return cached results, and the rest run live.

```typescript
const input: WorkflowInput = {
  name: "my-saved-workflow",
  resumeFromRunId: "<run ID of the earlier invocation>",
};
```